The control plane in Claude Managed Agents consists of agents and environments, and the data plane consists of sessions. Control-plane resources are relatively static, so the recommendation is to manage them with the `ant` CLI as version-controlled files. Sessions are dynamic, and the application drives them through the SDK with calls such as `sessions.create()`. The short form of the rule is "CLI for the control plane, SDK for the data plane".